**Q: People on our team start Claude Tag sessions from Slack. I was told those can't be retrieved through an API. Is that still true?**

It changed on Enterprise plans. The Claude Code 2.1.323 release (November 12, 2026) added Claude Tag sessions started in Slack to the Compliance API. With that addition, you can do two things through the API: list the sessions and read their transcripts. Two conditions came with it. The addition was for Enterprise plans, so check that your organization is on one, and it was released in beta. It specifically covers Claude Tag sessions that were started in Slack, which matches how your team uses them.